A neuroscience lab keeps its recordings on a Linux server in the back room. Priya has been cutting small samples from the data and attaching them to chats, since the real jobs are large and run for a long time.

Claude Science can run code on the server itself, and the recommended connection method for a server, lab machine, or cluster is remote control. Priya runs one command on the machine, which connects it over HTTPS. She gets that command at claude.ai/science by selecting **Add compute** under **Remote compute**.

Code sent to the server runs in a sandbox that limits which files and sites it can reach. That is a key difference from the other method, SSH, where Claude runs shell commands as the user with no sandbox. SSH is meant for cases where a firewall blocks remote control or SSH is already in use.